**Stopping `/compact` in Claude Code and telling the user why**

To prevent a compaction and explain the reason to someone who typed `/compact`, have a hook write the explanation to stderr and exit with code 2. Claude Code displays that stderr text for a manual compact.

```bash
echo "Compaction is blocked right now" >&2
exit 2
```

Returning JSON containing `"decision": "block"` is the other way to stop it. Both methods belong to the `PreCompact` hook event, which fires ahead of the compact operation.